**Q: I've looked around our university's Claude for Education setup and can't work out how to get the Audit Log going. How do we turn it on?**

The route runs through Anthropic support. Audit Log is disabled by default on Claude for Education, as are Primary Owner Data Exports and Thumbs Feedback. When a university has a legitimate need to access data, the request has to come from the Primary Owner, the person your university's organization designated to manage its Claude for Education accounts and their data. The Primary Owner reaches out to Anthropic support to request access and get it enabled. If you are not the Primary Owner yourself, find out who holds that role at your university and ask them to make the request.